`code_execution_tool_result` is a Claude API response block that holds code execution output. It can appear when another tool in the request lists code execution in its `allowed_callers`. The web search tool does this by default in version `web_search_20260209` and later, so a request that includes one of those versions may return this block type, and the code that parses the response should be ready for it.